**Update Organization Webhook Endpoint**

Update Organization Webhook Endpoint, part of the Claude API's beta organization Webhooks API, modifies an existing organization webhook endpoint. It uses the `POST` method on the path that names the endpoint by ID:

```
POST /v1/organizations/webhooks/{webhook_endpoint_id}
```

The update is partial. Only the fields sent in the request are changed, so any field that the request leaves out stays as it was on the endpoint identified by `{webhook_endpoint_id}`.